Draw a line around your private network and sort the five participants of a tunneled MCP request. The sender, Anthropic's back end, falls outside the line. So do the Cloudflare edge servers known as the tunnel edge. What remains inside is the connector that dials out (cloudflared), Anthropic's component that routes by hostname (the proxy), and the server that answers (the upstream MCP server). This is the layout of MCP tunnels on Claude Platform, a feature in research preview.